**I avoid Shift+Tab in the comment box of Claude Code permission prompts because it once approved everything for the session. Still true? And what do the other keys do?**

That was the behavior before v2.1.235: `Shift+Tab` inside the field selected the option that allows the action for the rest of the session, and your comment was discarded. From v2.1.235, on a file prompt such as Edit or Write, it closes the field just as `Tab` does.

`Enter` submits your answer with the comment attached, or without one if the field is empty. `Tab` closes the field without answering. If you close it that way and still want your text sent, press `Tab` again before you answer.